**`inference_geo`: the pin, its spellings and its exception**

`inference_geo` is a setting in the `model` field of a Claude Managed Agents (beta) agent that pins where inference runs. Java and PHP write it `inferenceGeo`; C# and Go write it `InferenceGeo`. When an update to a new model leaves it out, the agent loses the pin. An agent that lists other agents with the same pin behaves differently: the API returns a 400 error. Sending the pin avoids both results, as in this Python update of a retrieved `agent`:

```python
client.beta.agents.update(
    agent.id,
    version=agent.version,
    model={"id": "claude-opus-5-6", "effort": "medium", "inference_geo": "us"},
)
```